A theater-lighting rental firm is standing up a further deployment of the connection that already serves its equipment catalog in claude.ai, and the developer asks whether it needs a fresh identifier and address. It doesn't: another install of an existing Claude Enterprise MCP tunnel uses the same tunnel ID and domain. With Docker Compose, they sit in `.env`:

```bash
TUNNEL_ID=tnl_01...
TUNNEL_DOMAIN=abc123.tunnel.anthropic.com
```

These lines show the shape of the values. The real ones come from the tunnel's page in claude.ai, where the ID starts with `tnl_`.

Once the file is filled in, he asks an Owner (Owner or Primary Owner) to compare both values with that page. The human check matters because the stack's setup component can't detect a wrong domain. A Helm install gets the same review, applied to `values.yaml`.